Building an array of everything that a Claude API list method can return takes no page-handling code in the Anthropic TypeScript SDK. Although such lists come back in pages, the SDK will request each further page when iteration reaches it. The syntax that enables this is `for await ... of`, applied to the un-awaited call.

```typescript
async function fetchAllMessageBatches() {
  const allMessageBatches = [];
  for await (const messageBatch of client.messages.batches.list({ limit: 20 })) {
    allMessageBatches.push(messageBatch);
  }
  return allMessageBatches;
}
```